A mobile developer wants his Claude Code review agent to report problems in a particular layout, so he has started describing that layout inside the bullet that says when the agent should run. The bullet keeps getting longer.

The agent-development skill in Anthropic's plugin-dev plugin handles this in its guide "Agent Triggering: Best Practices", under the heading "Trigger condition only — output format goes elsewhere". A scenario in the "When to invoke" section states the trigger condition, and details of how results are presented live in another part of the agent file. The guide's example refers to that other part instead of repeating it:

```markdown
- **Review.** The user asks for a review. Run the review and report findings as specified in the Output Format section.
```

He moves his layout description into an Output Format section and points to it from the bullet.